**A command stops at its timeout in Claude Code**

When a long command in Claude Code is stopped at its timeout where you expected it to move to the background, bare mode is one explanation. Starting with v2.1.286, that mode gives Claude no background commands and no background subagents, and it also disables the rest of what `CLAUDE_CODE_DISABLE_BACKGROUND_TASKS` turns off. The mode is active whenever the session was launched with the `--bare` flag.